**Q: We manage Claude Desktop 3P from the Enterprise Admin Console. Which config key do I push to enable the built-in browser?**

You don't use a key. Organizations managed from the Enterprise Admin Console control the built-in browser from the console instead of with configuration keys.

1. In **Organization settings** on claude.ai, open the **Capabilities** page in the **Desktop 3P** section.
2. Under **Built-in browser**, turn on the **Allow the built-in browser** switch. The change takes effect when users restart Claude Desktop.
3. Allow `releases.claude.com` through your firewall. It's needed for the site safety check, which checks public website addresses against Anthropic's site safety list.

After that, choose which sites Claude can act on under **Browser site permissions**.